`events.list(&session.id).auto_pager()` is paired with a check on event IDs when a Rust client uses it to catch up after reconnecting to a Claude Managed Agents (beta) session. The call reads the session's history, and the client may have processed part of that history before its stream dropped. The rule is to skip any event whose ID has already been handled and to process the rest. In this expression, `events` comes from:

```rust
let events = client.beta().sessions().events();
```